**Can I get Cowork usage through the Analytics API, or is it only Chat and Claude Code?**

You can get Cowork there too. Anthropic's Analytics API, which gives Claude Enterprise organizations programmatic access to the metrics in the analytics dashboard, carries Claude Cowork analytics next to the Chat and Claude Code data. A reporting tool that already pulls Chat or Claude Code numbers can draw on the same API for Cowork. In the dashboard, the Cowork metrics are under Analytics > Cowork: sessions per day, the percentage of users with one or more Cowork sessions, and daily, weekly, and monthly active Cowork users. The API has to be enabled first, and only the organization's Primary Owner can do that and create the keys.